Due diligence reports, disclosure reviews, and regulatory filings are multi-step legal tasks that, according to a Claude Marketplace listing, can be handed to AI agents while the legal team keeps the judgment calls. Users set up those agents through the workflow automation feature of Harvey, the Claude-powered legal AI platform, which the listing says takes care of the remaining work.